When Anthropic has verified the identity of a plugin's developer, the Claude Marketplace shows the developer tier Verified on that plugin's listing. One plugin carrying this tier is filed in both the Engineering category and the APIs category, and Terpomo Software is named as its maker. That plugin is Pmitz, which adds subscription plans, feature access and usage limits to applications.